Automated quality checks on pull requests are one of the capabilities offered to Claude Code users who work with Langfuse, the open-source LLM engineering platform for tracing, prompt management and evaluation. The Langfuse plugin for Claude Code describes this capability as CI/CD gating. The mechanism behind it is a GitHub Action, and its name is `langfuse/experiment-action`.